**Adding and reviewing versions of a skill**

A skill on Claude Platform can have multiple versions, kept under the skill's own path in the Skills API (out of beta). To give an existing skill another version, send a `POST` to `/v1/skills/{skill_id}/versions`. To see which versions the skill has, send a `GET` to that identical path. The `POST` form is the CreateVersion operation, and the `GET` form is ListVersions.